**bedrock-runtime, async tools: full model list and limits, please.**

Amazon Bedrock (bedrock-runtime) has two limits on async tools, the Messages API feature for answering a slow tool call right away and sending Claude its result later. You must call the model through InvokeModel, since Converse doesn't offer the feature, and it isn't available in AWS GovCloud.

Within those limits, 13 models are supported:

- Claude Fable 5.2, 5.1 and 5
- Claude Mythos 5.2 and 5.1
- Claude Opus 5.6, 5.5, 5 and 4.8
- Claude Sonnet 5.6, 5.5 and 5
- Claude Haiku 5.5

Compared with the Claude API's 14 models, the one missing is Claude Mythos 5. Amazon Bedrock without the bedrock-runtime label is a separate platform entry with a different list.